**Q: I just joined a company that uses the Claude Team plan. How do I find out who our Primary Owner is?**

Open Settings > Account. Members of a Claude Team or Enterprise organization can usually see the Primary Owner there. There is one exception to watch for: if your organization has set an internal help contact, Settings > Account shows that contact instead of the Primary Owner. In that case, ask the help contact who your Primary Owner is.

Don't assume that the name displayed is the Primary Owner. Setting a help contact doesn't change who the Primary Owner is; it changes which person appears on that settings page.